Tomás, an IT administrator at a university lab, is scripting a lookup for a researcher's ask to raise a spending cap. His first draft puts the researcher's email address in a query string, and he wonders whether that is how the lookup identifies what to fetch.

For Get Spend Limit Increase Request, a beta organization endpoint of the Claude API, the identifier is a path parameter, meaning a value placed inside the URL path. There is exactly one: `spend_limit_increase_request_id`, a string holding the ID of the spend limit increase request to retrieve. Tomás drops the query string and builds the URL from that ID:

```bash
curl https://api.anthropic.com/v1/organizations/spend_limit_increase_requests/$SPEND_LIMIT_INCREASE_REQUEST_ID \
    -H 'anthropic-version: 2026-10-21' \
    -H "Authorization: Bearer $ANTHROPIC_API_KEY"
```

The shell variable `SPEND_LIMIT_INCREASE_REQUEST_ID` supplies the path parameter.